After swapping Claude Sonnet 5 into an automated code reviewer, a mobile game studio reran its benchmark of planted bugs. Recall, the share of real bugs that get reported, went down. The lead engineer is ready to roll back to the previous model.

A rollback would be premature. The studio's harness, meaning the prompts and scaffolding around the model, was tuned for an earlier model. Such a harness might show lower recall at first on Claude Sonnet 5, and the likely explanation is a harness effect, not a regression in capability. Precision, the share of reported findings that are real bugs, typically goes up. Measured recall can drop at the same time, even though the underlying ability to find bugs has improved in Claude Sonnet 5. The place to look is the review prompt: instructions such as "be conservative" might be followed more faithfully now, so fewer discovered bugs get reported.